**Design note: conversation state for a chat feature built on Claude**

**Context.** The feature lets a person ask Claude a question through the Anthropic API and then ask follow-ups that depend on earlier answers. For Claude to have that earlier context, the application must handle the conversation state itself, so the design stores every message locally.

**Data shape.** The state is a Python list named `messages`. Each entry is a dictionary with a `role` key, which says who produced the text, and a `content` key, which holds the text. Two roles are used. What the person writes is recorded as `{"role": "user", "content": text}`, and what Claude replied is recorded as `{"role": "assistant", "content": text}`.

**Write path.** Two helper functions add entries, one for each role:

```python
def add_user_message(messages, text):
    user_message = {"role": "user", "content": text}
    messages.append(user_message)

def add_assistant_message(messages, text):
    assistant_message = {"role": "assistant", "content": text}
    messages.append(assistant_message)
```

Both take the list and a piece of text, wrap the text in the right role, and append the result to the end of the list.

**Turn sequence.** The application records the opening question with `add_user_message` and sends it to Claude. When the response arrives, `add_assistant_message` adds it to the same list. The person's follow-up goes in next as another user message. The application then sends the entire list to Claude, not only the newest entry. After one question, one reply and one follow-up, the second request carries three messages in the order user, assistant, user.